An authorization server that gets a workload authorization grant request with no scopes listed will apply its default scope or refuse the request. When scopes are listed, the same server still has the final say over which ones it grants. To ask for particular OAuth scopes in this Claude Managed Agents beta (Claude API, available by request), put them space-separated in the optional `scope` field of the `wag` vault credential, using a value such as `tickets:read`.